A university library's Java service, which asks Claude to draft catalog descriptions, is being deployed to EC2 instances in the same region as its Claude workspace. The developer would prefer not to hard-code the region, and his home-made helper that reads it from a properties file feels redundant.

The Java SDK's client for Claude Platform on AWS is `AwsBackend`, currently in beta. It reads the region from the environment only when the code calls `AwsBackend.fromEnv()`; exporting `AWS_REGION` has no effect on the region otherwise. That call relies on the default AWS Region provider chain, which also checks the AWS config file and EC2 instance metadata, so the library's instances have more than one place to supply the value. The alternative is an explicit `.region()` when creating the client. No default region exists, so the client fails with an error if it needs a region and finds none.